So that people would not need to pick where to get their work done, Anthropic announced a change that dropped a separate product name. Pro, Max, and Ultra were the plans receiving the update when it was announced, and Anthropic said additional plans would come later. Under this change, what had been called Claude Cowork became simply Claude.